**I'm writing the Role for cma-dispatcher by hand. We use `-claim-mode sandbox_claim`. Which verbs go on the Sandbox objects themselves?**

Four of them: get, list, watch and patch, on the `sandboxes` resource in the `agents.x-k8s.io` API group. Watch the group name, because `sandboxclaims` and `sandboxwarmpools` live in a different one, `extensions.agents.x-k8s.io`.

Create and delete on `sandboxes` are not part of the claim path's Role, since on that path cma-dispatcher creates and deletes SandboxClaims to give each session its Kubernetes Agent Sandbox pod. The patch verb is what lets it suspend and resume a sandbox. Those two extra verbs, create and delete, are required on `sandboxes` only with `-claim-mode direct`, where the dispatcher creates the Sandbox itself.